**Q: We're tidying up our Claude organization and want to swap out, or maybe archive, the service account behind our Linked billing app. Customers are already linked. What breaks?**

Billing can break, partly or completely, depending on which action you take. The account in question is the operator service account, the one your OAuth app uses to bill linked customers. Changing it to a different account stops customers' OAuth tokens from billing. Archiving it goes further and stops all billing as your app. After either action, `auth.claude.com` also refuses every refresh of a working token with `unauthorized_client`. Check which service account is the operator on the app's **Client authentication** tab before the cleanup. Linked billing is in beta on the Claude API.